**Before sessions get cloud permissions through the proxy**

Claude Code sessions can end up holding every permission of a cloud identity if they're allowed to use the one that the proxy's pod has. Two safeguards come first: the cloud identity limits, and the best-effort blocks on dangerous cloud calls switched on. Any cluster or cloud account hosting a runner, the orchestrator that starts runners, or the proxy itself also falls under the limits meant to protect the proxy's VM and disk. This warning covers Kubernetes deployments of the self-hosted Agent Proxy, which is in public beta.